In October 2026, Mei, an admin at a publishing group on Claude's Enterprise plan, saved a setting meant to let Claude forward email without asking. Editors are still prompted each time, and a notice about these actions has now appeared for her.

The notice concerns the 11 limited Outlook, Calendar, and Teams write tools of Claude's Microsoft 365 connector, for which users in Team and Enterprise organizations that added it before November 9, 2026 can't choose Always allow by default. An admin who sees the notice can set these tools to Always allow in Review write tools, in Review tool restrictions, or on the Tools tab. Two details affect Mei. An Always allow saved before November 9, 2026 doesn't end the limit until it is saved again. Her group also has two Microsoft 365 connectors, so she must save the tool on each one.